A tabletop role-playing companion app generates villains' speeches with `claude-fable-5-2`. Its author wants a second model to take over when a request is declined, has found the dated identifier that unlocks this, and has pasted it into the JSON body beside `max_tokens`.

That identifier is a beta feature ID, and on the Claude API such IDs belong in the `anthropic-beta` HTTP header. The header is required whenever a request uses a beta feature. Here the feature is refusal fallbacks, which re-run a declined request on another model within the same call. The `fallbacks` parameter goes in the body and the ID goes in the header:

```bash
-H "anthropic-beta: server-side-fallback-2026-07-01"
```

```json
"fallbacks": [{"model": "claude-opus-4-8"}]
```

This array form also accepts `server-side-fallback-2026-06-01`; any other `server-side-fallback-*` value returns a 400. The Batches API rejects `fallbacks`, and it is unavailable on Amazon Bedrock, Vertex AI and Microsoft Foundry.